`stamp_elapsed(messages, clock)` appends the team's clock line, such as `[elapsed 252s]`, to the newest user message. In the Claude Cookbook multi-agent latency notebook (Python), the `run_agent` loop calls it right before every Messages API request whenever `show_clock` is true. The returned line is written to the run's log as a `[clock]` entry, next to `[task]` entries for what each agent was asked and `[report]` entries for delivered helper reports.

```python
if show_clock:
    line = stamp_elapsed(messages, clock)
    log(hub, clock, name, f"[clock] {line}")
```